A consultancy developing a contract-summarizing product has two Anthropic organizations, one for experiments and one for production. To save effort, an engineer plans to try a company-owned Amazon S3 bucket for Claude's safety data in the experimental organization and move it to production afterward.

That plan should be dropped. With customer-owned storage in Enterprise Frontier Safeguards (EFS, in beta), the first use of a bucket ties the bucket, its name, its key, and its roles to that Anthropic organization. The tie should be treated as permanent.

First use means any of these: selecting the bucket for a workspace and saving, creating a workspace with it, or, in the Admin API, the first attach request that succeeds. After that point, the engineer shouldn't count on the production organization using the same bucket, name, key, or roles for customer-owned storage. Production should get its own set.